**Q: My understanding is that `userPluginMarketplacesEnabled: false` only stops users from adding new marketplaces in Claude Desktop, and that ones they already added keep working. Right?**

That described the earlier behavior, when only adding marketplaces was blocked. Claude Desktop v2.16120.0 (2026-09-29) widened this third-party (3P) setting. When it is `false`, these rules apply to plugin marketplaces that the organization did not provision:

- They are hidden.
- Installs and updates from them are refused.
- Code and Cowork sessions are told not to load their plugins.

A marketplace that a user added on their own before you set the key is therefore affected as well, along with the plugins installed from it.